Sample data seemed like a helpful thing to bundle, so a developer at a greenhouse-automation firm added a month of sensor readings to the team's climate-advisor plugin. The file holds millions of nearly identical rows. It compresses to almost nothing, and yet the upload is rejected.

The rejection comes from the content scan behind the Plugins API, which Claude Enterprise organizations use to publish plugins. The scan refuses any version whose files, taken together, unpack to more than 50 times the size of the archive that Anthropic stores for that version. Anthropic can change that ratio. While content scanning is on, the upload gets `400`, and the error's `message` says that the files are too repetitive.

The repair is to remove the repetitive file or shorten it. Logs and data files are the usual cause, so here the developer trims the readings to a small sample and uploads again.